`name`, a read-only String on each entry of `items` in the Anthropic Terraform provider's `anthropic_beta_memory_stores` data source, is the human-readable name of a memory store. It is 1–255 characters long. The store's mount-path slug under `/mnt/memory/` is derived from this name, so it serves as more than a label.

```hcl
data "anthropic_beta_memory_stores" "all" {}

output "names" {
  value = data.anthropic_beta_memory_stores.all.items[*].name
}
```